**My generated summaries stop partway when I send `max_tokens=1024`. Does Claude think it's finished?**

Look at `stop_reason` on the response. If it reads `"max_tokens"`, Claude did not finish: generation ran into the `max_tokens` limit on your Claude API request. You can fix that by raising `max_tokens` or by using streaming.

```python
if response.stop_reason == "max_tokens":
    print("Truncated: raise max_tokens or use streaming")
```

Two other values are worth telling apart from truncation in your Python code. `"end_turn"` means Claude completed its response naturally. `"stop_sequence"` means generation hit a custom stop sequence, so check that one if you have defined any.